Olumide writes TypeScript for a logistics platform where dispatchers from different carriers share one Claude Agent SDK assistant. A carrier reports odd behavior, and he cannot isolate that carrier's runs in his telemetry.

The fix in the TypeScript Agent SDK is to set `options.env` for each `query()` call so that `OTEL_RESOURCE_ATTRIBUTES` carries the requesting user and tenant, alongside the OpenTelemetry exporter configuration:

```typescript
const options = {
  env: {
    ...process.env,
    // ... exporter configuration ...
    OTEL_RESOURCE_ATTRIBUTES: `enduser.id=${encodeURIComponent(request.userId)},tenant.id=${encodeURIComponent(request.tenantId)}`,
  },
};
```

The `request` object is the incoming request from his web framework. `encodeURIComponent` percent-encodes the IDs, because the variable reserves commas, spaces, and equals signs. The `...process.env` line also matters: in TypeScript, `env` replaces the inherited environment entirely. Every span and event from that request then carries `enduser.id` and `tenant.id`, so Olumide can filter on the carrier.